Creating customized subagents and skills is one use that Vibecode expects to make of Claude going forward, with Claude staying at the core of the product. Immediate integration of each new Anthropic model upon release is also part of the plan. Anthropic's customer case study presents both points as the intentions of Vibecode, the mobile-native app builder.